Any `stop_reason` other than `"tool_use"` ends the client tool loop on the Claude API, the loop in which an application runs tools for Claude and returns their results. Examples include `"end_turn"`, `"max_tokens"`, `"stop_sequence"` and `"refusal"`. At that point, Claude has either produced a final answer or stopped for another reason that the application should handle.